Planning a single usage report for every Claude Code setup in the company, an architect at an airline crew-rostering vendor lists two: most developers work through the Claude API, while one squad uses Claude Platform on AWS. He assumes one endpoint will return both.

It won't. The Claude Code Analytics API tracks Claude Code usage on the Claude API and nothing else; other deployments fall outside it. Requests to `/v1/organizations/usage_report/claude_code`, made with Admin API credentials, will give daily sessions, commits, tool actions and estimated cost for the first group only.

The squad on Claude Platform on AWS views its Claude Code usage on the **Usage** page in the Claude Console instead. The architect's report labels its API-fed figures as Claude API usage so that readers don't mistake them for a company-wide total.